A `PostToolUse` hook in the TypeScript Agent SDK can set `additionalContext` (a string), `classifierContext` (a short string for the auto mode permission classifier) and `updatedToolOutput` (typed `unknown`) in its `hookSpecificOutput`. A fourth field, `updatedMCPToolOutput`, still appears in the type but is deprecated. Use `updatedToolOutput` in its place, since that field works for all tools.

```typescript
const output: SyncHookJSONOutput = {
  hookSpecificOutput: {
    hookEventName: "PostToolUse",
    updatedToolOutput: "...",
  },
};
```